**The `continueAfterReload` setting**

`continueAfterReload` governs what the Claude Code VS Code extension does when a reload interrupts Claude. By default, Claude continues the interrupted step if the interruption happened within the last hour. There are exceptions where Claude waits for you anyway, such as when another Claude Code process has the session open. Uncheck `continueAfterReload` to have Claude wait for you after a reload.